A hair salon's appointment bot answers customers by text message. To keep replies short, its developer paired a small `max_tokens` with a prompt line telling the model to reply without thinking it over. The pair worked on Claude Fable 5.1. On Claude Fable 5.2 at `medium` effort, some replies arrive empty.

The small limit depended on the prompt line. Claude Fable 5.1 usually skips thinking when told to, which left the tokens for the reply. Such a line doesn't keep Claude Fable 5.2 from thinking at `medium` effort and above, and thinking tokens count toward `max_tokens`. The request can therefore run out of tokens before any text, stopping with `stop_reason: "max_tokens"` after a `thinking` block.

The developer should remove the line, then either raise `max_tokens` to leave room for thinking or pick a lower effort level, the parameter that controls how deeply the model thinks.